**Is there a Claude plugin that can put a whole folder of product photos onto my Etsy listings at once?**

Yes. Bulk Photo & Video Upload for Etsy is a plugin listed in the Claude marketplace, under claude.com/marketplace/plugins. According to its listing, it uploads photos and videos from a folder to many Etsy listings, so one folder of files can be spread across several products.

The listing names two further jobs that the plugin does. It can set the main photo of a listing, and it can write alt text, the written description attached to an image. The plugin's marketplace page carries an "Add to Claude" button.